**`test_skill` after creating a new skill version**

`test_skill` is a helper of the Claude Cookbook's Python notebook on custom skills for Claude. After adding healthcare benchmarks to its Financial Analyzer skill and creating a new version, the notebook calls the helper to verify the enhancement. The arguments are the Anthropic client, the same skill ID as before (`financial_skill_id`), a prompt containing a healthcare company's financials, and the model name. The notebook then prints the response's content blocks whose type is `text`.

```python
response = test_skill(client, financial_skill_id, healthcare_test_prompt, MODEL)
for content in response.content:
    if content.type == "text":
        print(content.text)
```